Before a computed binder is ordered, expressed or shown outside the team, a person should view several models beside the target to verify the claimed site and a plausible interface, and search all sequences in public and in-house collections for close matches to known proteins or the target's existing binders. The dossier's developability table is compared with the expression system's rules, and its "not checked" section with the team's diligence list. The team also confirms it applied the verdict of the held-out predictor, the one kept out of the session. These five steps are the hand checks in Anthropic's Binder Gauntlet guide.